**No browser tab after starting Claude Science on a Mac**

A wait of a few minutes before anything appears in the browser is normal the first time the Claude Science desktop app starts on macOS. During that time it prepares its runtime along with starter environments for Python and R, and a tab in the default browser follows. When no tab arrives, the remedy is a click on **Claude Science** in the Dock. The Dock and the **Applications** folder are also where the app is started. Access to this standalone app ended December 16, 2026 (Enterprise: January 8, 2027), and Claude Science now runs within Claude.